**The `anthropic-version` header on Revoke API Key**

`anthropic-version` is a request header accepted by the Claude API's Revoke API Key endpoint, the beta organization call `POST /v1/organizations/api_keys/{api_key_id}/revoke` that permanently turns an API key off. The header's value is a string, and on this endpoint it is optional. The example request in the Claude API reference includes it, set to `2026-10-21`:

```bash
-H 'anthropic-version: 2026-10-21'
```